**Incident review: a turn counter in the system prompt**

**Summary.** A coding agent calling `claude-sonnet-5-6` through the Claude API began receiving 400 errors after the first turn of a conversation. The message read `The block is bound to a different conversation`.

**Background.** Claude Sonnet 5.6 has preserved thinking, which governs whether Claude can use the thinking blocks that code sends back from earlier turns. Usable blocks remain in context and are billed as input, and assistant turns should be returned exactly as the API produced them. The agent did return its turns unmodified.

**Cause.** A recent change wrote the current turn number into `system` on every request. On models with preserved thinking, any change to `system`, `tools` or an earlier message makes the thinking blocks after it fail the prefix check, and the request can then get a 400 error.

**Scope.** The same edit would be a risk on every model with this stable feature: `claude-fable-5-2`, `claude-mythos-5-2`, `claude-fable-5-1`, `claude-mythos-5-1`, `claude-opus-5-6`, `claude-opus-5-5`, `claude-sonnet-5-6`, `claude-sonnet-5-5` and `claude-haiku-5-5`.

**Option rejected.** With `prefix_mismatch_behavior`, a developer picks between a 400 error and having the API drop the blocks that fail the check. Dropping would have stopped the errors, but it has a cost, and the edit itself would have remained.

**Fix.** The system prompt now stays constant for the life of a conversation, and the agent only appends to its history.

**Follow-up.** The agent now logs `input_transformations` from each response. That field lists the thinking blocks the API dropped or let through, so the team can see what happened to a block when no error was raised.